The Claude Office add-ins (Excel, PowerPoint, Word, Outlook) set up authentication on third-party platforms according to the connection path. An LLM gateway uses manual entry in the add-in UI. Microsoft Entra ID covers Amazon Bedrock, keyless Microsoft Foundry, and Entra gateways managed from the Enterprise Admin Console. Vertex AI signs in through Google OAuth, and Foundry can alternatively use an Azure API key. Claude Code, by contrast, takes its gateway authentication from environment variables, a settings file or helper scripts.